**Placeholder skill names and missing file paths in Cowork telemetry**

A placeholder name in place of a non-Anthropic skill or plugin, and connected folders listed without the paths of files Claude read, modified, or touched (through MCPs or otherwise), share one cause in Claude Cowork's OpenTelemetry events. Connected folders and skill and plugin use are recorded regardless on Team and Enterprise plans, but file paths and those actual names need more. They require content capture, the option set by the `otlpContentCapture` device policy, to include tool details.